**I was taught that the thinking budget always has to fit inside `max_tokens`. Are there no exceptions?**

There is one. In extended thinking, the deprecated fixed-budget mode, `budget_tokens` can be larger than `max_tokens` when interleaving is in use. Interleaving means Claude thinks between tool calls, which on models such as Claude Opus 4.5 and Claude Haiku 4.5 requires the `interleaved-thinking-2025-05-14` beta. The budget then covers every thinking block in one assistant turn, which is why the larger value is allowed. A ceiling remains: a budget above the model's context window returns a 400 error. Without interleaving, your rule holds, and a budget equal to or greater than `max_tokens` also returns a 400 error.